**Vertex AI direct path (Claude for M365)**

Vertex AI direct is the connection path on which Claude's Office add-in authenticates through Google OAuth and calls Google Cloud Vertex AI directly. Two pieces must be in place. The first is a Google Cloud project that has the Vertex AI API enabled and has Claude model access. The second is a Google OAuth client configured with the add-in's redirect URI.